**Making `/model` list your organization's models**

Out of the box, running `/model` in Claude Code opens a picker with the built-in lineup of models. An organization that runs its own set of models can have them listed there, in a chosen order and under names its developers recognize, either appended after the built-in entries or shown instead of them. The settings key that does this is `modelPicker`, available from Claude Code v2.1.242 onward.